# Worked Example: A Next.js Component for the Zoom Video SDK UI Toolkit

The partner-built Zoom plugin for Claude, in its `ui-toolkit/web` skill, gives this pattern for embedding Zoom's prebuilt video interface in Next.js or React.

```typescript
'use client';

import { useEffect, useRef } from 'react';

export default function VideoSession({ jwt, sessionName, userName }) {
  const containerRef = useRef<HTMLDivElement>(null);
  const uitoolkitRef = useRef<any>(null);

  useEffect(() => {
    let isMounted = true;

    const init = async () => {
      const uitoolkitModule = await import('@zoom/videosdk-zoom-ui-toolkit');
      const uitoolkit = uitoolkitModule.default;
      uitoolkitRef.current = uitoolkit;
      await import('@zoom/videosdk-ui-toolkit/dist/videosdk-zoom-ui-toolkit.css');

      if (!isMounted || !containerRef.current) return;

      const config: any = {
        videoSDKJWT: jwt,
        sessionName: sessionName,
        userName: userName,
        sessionPasscode: '',
        features: ['video', 'audio', 'share', 'chat', 'users', 'settings'],
      };

      uitoolkit.joinSession(containerRef.current, config);
      uitoolkit.onSessionJoined(() => console.log('Joined'));
      uitoolkit.onSessionClosed(() => console.log('Closed'));
    };

    init();

    return () => {
      isMounted = false;
      if (uitoolkitRef.current && containerRef.current) {
        try {
          uitoolkitRef.current.closeSession(containerRef.current);
        } catch (e) {}
      }
    };
  }, [jwt, sessionName, userName]);

  return <div ref={containerRef} style={{ width: '100%', height: '100vh' }} />;
}
```

The `'use client'` component loads the package dynamically inside `useEffect` and keeps its default export in `uitoolkitRef`, where the cleanup function can reach it. After the imports finish, a guard returns early unless `isMounted` is still true and the container exists, so `joinSession` runs only under both conditions.

Three config fields come from props: `videoSDKJWT`, `sessionName` and `userName`. The passcode is an empty string, and six features are enabled. The callbacks given to `onSessionJoined` and `onSessionClosed` log when the session is joined and closed.

During cleanup, `isMounted` becomes false and `closeSession` is called on the container inside a try/catch.

TypeScript may complain about the CSS import. The skill offers two remedies: allow CSS imports in the app, for example with a global `declare module "*.css";`, or move the import out of the component into a global entrypoint such as the Next.js layout or `_app`.